For scored tests of a new model, known as evals, to run smoothly, leading investment firms link Claude to internal systems and to their data providers. They also make sure their skills, the written instructions encoding how senior people work, stay up to date. Both habits are part of the model-switching practice in "The AI investment firm," a guide by Anthropic.